Novelty, obviousness, § 112, § 101 and enablement are all questions about a patent's validity, and a reader of a first-look triage of blocking patents should expect no opinion on any of them. The memo may mention known Patent Trial and Appeal Board (PTAB) proceedings, without ruling on validity itself. This limit is one of the stated exclusions of `/ip-legal:fto-triage`, a skill in the ip-legal plugin that Anthropic publishes in its claude-for-legal repository.